# Four misconceptions about building agents on Claude Fable 5

**"Memory requires special infrastructure."** A place to write notes is enough, and it can be a Markdown file. Claude Fable 5 does particularly well when it can record lessons from one run and consult them in later ones. A good format is one lesson per file, headed by a one-line summary, covering both corrections and confirmed approaches and explaining why each mattered.

**"Every agent needs a `send_to_user` tool."** This developer-defined tool displays a message verbatim while the agent keeps working. It earns its place when the user experience depends on exact content mid-task: a generated code snippet, a drafted message, a progress update with specific numbers, or a direct reply to a question asked mid-loop. If the agent merely narrates routine progress, the model's own summaries are typically adequate.

**"Once `send_to_user` is defined, the model will use it."** Claude Fable 5 rarely calls the tool unless the system prompt tells it to. The prompt should say to call it between tool calls whenever there is content the user must read verbatim, and to use it only for user-facing content. Pushing narration or internal reasoning through it defeats the purpose.

**"The shortest final summary is the best one."** After unattended work, such as an overnight run, the final message is the user's first view of anything that happened. A readability addendum in the prompt asks Claude Fable 5 to open with one sentence on the outcome, then explain the one or two things it needs from the user as if they were new. It calls for complete sentences, spelled-out terms, and a plain-language clause for each file, commit, flag or identifier. Vocabulary coined during the work is dropped unless re-introduced, and clarity wins whenever it conflicts with brevity.